**`ToolUse`, `ServerToolUse` and the other tool variants of `BetaContentBlock` (C#, beta)**

`ToolUse` and `ServerToolUse` are two of the 12 tool-related variants among the 18 that `BetaContentBlock` defines in the Anthropic C# SDK. Seven more are results: `WebSearchToolResult`, `WebFetchToolResult`, `AdvisorToolResult`, `CodeExecutionToolResult`, `BashCodeExecutionToolResult`, `TextEditorCodeExecutionToolResult` and `ToolSearchToolResult`. The last three concern MCP: `McpToolUse`, `McpToolResult` and `McpToolListing`. Each variant name follows `TryPick` to form the method that narrows a block of a beta Claude response.

```csharp
if (block.TryPickToolUse(out BetaToolUseBlock? tu)) { }
```